Artifacts that use Claude, meaning Claude artifacts that call Claude directly and work as small apps, require no API keys and cost their creator nothing. Sharing is free whether 10 people or 10,000 use the artifact, because usage counts against each person's own plan limits rather than the creator's. On Team and Enterprise plans, people in your organization can use what you share without adding cost for you.